A text block after the `tool_result` blocks is the non-beta way to send per-turn reminders on the Claude API without breaking the prompt cache. The reminder goes at the end of the user message that returns tool results. On later requests the earlier copies remain in the history and are never deleted, so the cached prefix stays byte-identical. Use this form when the request does not carry the `mid-conversation-system-clear-at-2026-08-21` beta header, which enables turn-scoped `clear_at` system messages.